**Decision guide: a response just arrived, so what does the application do next?**

An application using Claude's text editor tool (`str_replace_based_edit_tool`) with the Python SDK faces the same choice after every `client.messages.create` call. The contents of the response settle it.

**Does `response.content` contain a tool call?** Loop over the blocks and test `content.type == "tool_use"`. A `tool_use` block is Claude's request for a file operation.

**If yes, run it and package the outcome.** Pass the block to your handler, the function that performs the file operation, and build the reply from what it returns:

```python
tool_result = {
    "type": "tool_result",
    "tool_use_id": content.id,
    "content": result,
}
```

For an edit that worked, `result` can be as simple as the string "Successfully replaced text at exactly one location."

**Then assemble the follow-up request.** In a session where `claude-opus-5-6` fixed a missing colon in `primes.py`, the request reporting the edit contained these parts:

1. The `tools` definition, identical to the earlier calls.
2. The previous messages of the conversation.
3. Claude's whole `assistant` turn, meaning its `text` block together with its `tool_use` block.
4. A `user` message holding the `tool_result`, placed after that assistant turn, with `tool_use_id` equal to the `tool_use` block's `id`.

**If no, there is nothing for the handler to run.** The `primes.py` session ended this way. Once the successful `str_replace` result was delivered, `claude-opus-5-6` returned `stop_reason: "end_turn"` and a single `text` block. That text named line 19 in `get_primes`, showed the line before and after the change, and explained why Python needs the colon. No additional `tool_use` block followed, so the application had no result to send back.